**Overview pane in a Claude Code project**

The Overview pane sits beside the project conversation in a Claude Code project and tracks the project's threads, the parallel sessions Claude starts for each task. Projects, found at claude.ai/code or in the Code tab of the Claude desktop app, are in public beta on Pro, Max, Ultra, Team, and Enterprise plans. The pane is already open the first time you open a new project. After you close it, the side panel button at the top right of the project brings it back. While the pane is closed, that button shows a dot when a thread is waiting on you.